Claude Haiku 5.5 is a current Claude model whose pricing starts from $0.10 per million input tokens and $0.50 per million output tokens. It offers a 1M-token context window and 128K max output tokens, its effort parameter defaults to `medium` on the Claude API, and its reliable knowledge cutoff is June 2026. Anthropic lists its thinking as "Adaptive." Claude Fable 5.2, Claude Fable 5, Claude Opus 5.6 and Claude Sonnet 5.6 are instead listed as "Adaptive (always on)."